Noor, an identity engineer, saw a field called `tenant` in Claude's token and compared it with her company's identity provider tenant ID. Every request failed.

In the identity token that Claude Tag presents through Federated agent access, `tenant` is the Claude organization ID, the same value as the `org/` segment of the subject. It is not a cloud or identity provider's tenant ID. Alongside `iss`, `sub`, `aud`, `iat`, `nbf`, `exp` and `jti`, the token carries claims like these (made-up IDs):

```json
"tenant": "org_01Hx7rQkPzT9sN3mVbJw2eYd",
"agent_id": "cagt_01Mz4kVnXr8TqWb2pLsJ7hYe",
"profile_id": "capp_01Qw9tHnKj5Rz3mXb7PvL2cY"
```

`agent_id` repeats the subject's `agent/` segment. `profile_id` is the ID of the bundle the connection belongs to, starts with `capp_`, and is informational. Noor fixes her rule by pinning `iss` together with `tenant` set to her Claude organization ID.